**Authenticating and addressing a BigQuery call from @claude**

No real token has to be written into a BigQuery request made through the bigquery-api skill of claude-tag-plugins. The bearer value is supplied by the runtime, which means the placeholder `${BQ_TOKEN}` can stay as written in the header that accompanies all calls:

```
Authorization: Bearer ${BQ_TOKEN}
```

A call that sends a body adds `Content-Type: application/json`. As for the address, most paths take the project-scoped form `/projects/{project}/...`, and all of them hang off one root, `https://bigquery.googleapis.com/bigquery/v2`.